After one run of her recipe-testing agent, a cookbook publisher realizes that her quality checklist missed something: every recipe should state its yield. She asks whether tightening the checklist means releasing a new version of the agent. With a build made by Anthropic's launch-your-agent skill, it does not.

On Claude Managed Agents, an agent is versioned, and an update to it creates a new version. The system prompt is part of the agent, so criteria written there could only change through such an update. The skill instead puts the rubric, the per-criterion checks of the Outcome that a grader scores, in the session kickoff, sent as the `user.define_outcome` event. Sharpening the rubric later is therefore free and needs no agent version bump. She adds the yield criterion to the rubric and kicks off the next run.